The script is the part that does the waiting in a Claude Managed Agents session with async tools (beta). It is short code that the agent writes to call tools. When a tool finishes, its result is delivered to the script that called it, and what the agent reads is the script's output. Because the agent isn't the one held up by the call, the conversation can go on for as long as the tool is running.